Each step of a household-budget planner built on the Claude API starts cold. Claude reasons carefully about a family's spending in turn one, then seems to redo that work in turn four. The app stores only the reply text and throws the rest of each response away.

Claude can build on reasoning from earlier turns when the code sends the thinking blocks back, meaning the parts of a response that hold Claude's reasoning. Preserved thinking decides which of those returned blocks Claude can use. The fix is to store every assistant turn whole and send it back exactly as the API returned it, with nothing trimmed or rewritten.

The developer should budget for this. On models with preserved thinking, such as Claude Opus 5.5 and Claude Sonnet 5.6, usable blocks stay in context and are billed as input.